**Q: We're on a Team plan. Can I show a Claude Code artifact to three coworkers without making it public?**

Yes. On Team and Enterprise plans, an artifact (a live page Claude Code publishes to claude.ai) can be shared within your organization. You can grant access to specific people, which suits your three coworkers, or to everyone in the organization. Open the artifact in your browser and use the **Share** control in the page header.

Tell your coworkers to expect a login. To see the page, viewers have to sign in to claude.ai as members of your organization, unlike a public link, which needs no sign-in.